**Q: My Claude Code mod calls a model and also runs a process. How do I fake both when testing?**

A: Register a stub for each call with `on`. Stubs answer in Claude Code's place during `claude plugin test`, and for these two calls they return an object whose `value` is what the call resolves to in your mod:

```typescript
const usage = { input_tokens: 10, output_tokens: 5, cache_read_input_tokens: 0, cache_creation_input_tokens: 0 }

on('model.complete', () => ({ value: { isAnswered: true, text: '...', usage } }))
on('process.run', ($, e) => ({ value: { exitCode: 0, stdout: '...', stderr: '' } }))
```

Replace each `'...'` with your own text. The first answers `$.model.complete` and the second answers `$.process.run`. In the `process.run` stub, `e.argv` is the argument list, and `e.init` holds `cwd` and `timeoutMs`.